The nightly job that summarizes maintenance tickets for a chain of car washes began life on Farida's laptop, where it called Claude as Farida. It is moving to AWS, and the team wants it to have an identity of its own instead of borrowing an employee's.

Claude Platform's answer is a service account: a named identity in an organization that isn't a person. Code that authenticates to the Claude API through Workload Identity Federation acts as a service account, scoped to one workspace. The method needs an identity provider, a service that issues the workload a signed token saying what it is, and AWS does this. An organization admin sets it up in the Claude Console.

CLI sign-in differs on exactly this point. Code that uses a token from `ant auth login` acts as the person who signed in.